Tomorrow morning an account executive at a logistics software firm has a first call with a company she barely knows, and she still owes her manager a look at her open deals. She wants help with both, drawing on HubSpot and ZoomInfo.

Anthropic's sales plugin, part of the anthropics/knowledge-work-plugins repository, researches prospects, preps for calls, reviews pipeline, drafts outreach and builds competitive battlecards. Its connectors, which link Claude to outside tools through MCP servers, are Slack, HubSpot, Close, Clay, ZoomInfo, Notion, Jira, Fireflies and Microsoft 365.

In Claude Cowork she installs it from claude.com/plugins. In Claude Code she adds the marketplace and then installs the plugin:

```bash
claude plugin marketplace add anthropics/knowledge-work-plugins
claude plugin install sales@knowledge-work-plugins
```

The slash command `/sales:call-prep` is then available in her session.